**I'm new to this and writing my first script to pull an RBAC group from the Claude API. Where does my API key go in the request?**

Put it in the `Authorization` header, after the word `Bearer`. Anthropic's example request for the Get RBAC Group endpoint passes the API key as a bearer token, reading it from the `ANTHROPIC_API_KEY` environment variable:

```bash
curl https://api.anthropic.com/v1/organizations/rbac_groups/$RBAC_GROUP_ID \
    -H 'anthropic-version: 2026-10-21' \
    -H "Authorization: Bearer $ANTHROPIC_API_KEY"
```

The line that authenticates the call is `-H "Authorization: Bearer $ANTHROPIC_API_KEY"`. It uses double quotes so that the shell substitutes your key for the variable. This endpoint is part of the RBAC Groups API, which is open to Claude Enterprise organizations only.